**Q: I want fewer rounds in a /math-proof:siege run. Can I tack MAX_ROUNDS=8 onto the end of my problem?**

No. The siege skill of the math-proof plugin for Claude Code reads settings only at the start of the invoking message, before the problem. A token there counts as a setting when it has the form NAME=value, where NAME is a word of two or more capital letters and underscores and value is a whole number. DIR, the run directory, is the exception: its value is a path, quoted if it contains spaces. Put the settings first:

```
/math-proof:siege MAX_ROUNDS=8 WAVE_DEEP=6 <problem statement>
```

Placed after the problem begins, the token would be read as part of the mathematics.